**I assume MAIA only holds parcel records, so anything about schools or roads is out of reach. Correct?**

No, parcels are just one item among several. MAIA, the geospatial research engine for questions about places in the United States, says in its Claude marketplace listing that its data can include parcels, owners, zoning, buildings, contacts, businesses and points of interest, schools, roads and land use. Schools and roads are both named. The wording is "can include," which describes what a project may draw on. Beyond those categories, MAIA's agent is able to find suitable public map layers and add them, so a project can take in public map data in addition to the listed types.